The "Assignment Architecture" exercise in Claude Academy's Teaching AI Fluency course gives guidance on selecting the components of an AI Fluency assignment. It recommends choosing 2-3 components that work together coherently, adapting them so they feel natural in the context of the course, and ensuring that the workload is manageable for students and for the educator.